# Code review: a GitHub Actions federation rule for the Claude API

This draft body was written for `POST /v1/organizations/federation_rules`, which creates a rule that turns a verified external JWT into an OAuth access token. Its issuer is GitHub Actions.

```json
{
  "issuer_id": "fdis_01SDCCSbTxrXDpWc1phhtcfK",
  "match": {"subject_prefix": "*", "audience": "my-audience"},
  "name": "Prod Deploy",
  "oauth_scope": "workspace:developer",
  "attributes": {"owner": "claims.repository_owner"},
  "target": {
    "type": "service_account",
    "service_account_id": "svac_01SDCCSbTxrXDpWc1phhtcfK",
    "service_account_name": "deployer"
  },
  "workspace_id": "wrkspc_01AbCdEfGhJkLmNpQrStUvWx"
}
```

**`match` lacks a qualifying matcher.** It needs `claims`, `condition` or a `subject_prefix` that is more than a wildcard. `audience` cannot carry the rule by itself, and adding an `iss` claim equal to the issuer's `issuer_url` would not rescue it. Keep in mind that all populated matcher fields must pass.

**No tenant is pinned.** GitHub Actions is a well-known shared issuer, as are GitLab, Buildkite, Terraform Cloud and Google. Rules on these issuers must constrain tenant identity through an identity-bearing claim, a tenant-pinning subject prefix, or a CEL condition referencing an identity claim like `claims.repository_owner`. Setting `"subject_prefix": "repo:my-org/my-repo:ref:refs/heads/main"` resolves this comment and the previous one.

**`name` is not a slug.** Only lowercase letters, digits and hyphens are allowed, 1 to 255 characters. `prod-deploy` fits, provided no other rule in the organization has that name; a duplicate returns 409.

**Remove `attributes`.** The field is meant for CEL expressions `{name: expr}` that extract named values from claims, but it is not yet supported. Any non-empty value is rejected with 400, and responses always show null.

**`service_account_name` does nothing here.** It is the display name at read time and is ignored on writes. The `service_account` type is right, being currently the only target at creation; minted tokens act as that account.